Too many incoming Zoom WebSocket events can be dealt with in three ways: splitting traffic across multiple subscriptions so that different handlers get different events, discarding non-matching events inside the handler, or limiting the subscription to the events actually needed. The Zoom plugin, a partner-built Claude plugin in Anthropic's knowledge-work-plugins repository, offers these suggestions in its WebSockets reference under the heading Event Filtering.